An insurance-quote chatbot starts failing after a colleague tidies up cloud permissions. Its workspace uses a customer-managed encryption key (CMEK), and requests return a 400 error, `cmek_key_disabled`:

```text
Customer-managed encryption key is disabled or revoked. Re-enable the key to restore access.
```

On Claude Platform, this error means the company's key management service refused Anthropic's call. A disabled key is only one explanation, so the developer works through four causes in order:

1. The key is disabled.
2. Anthropic's access to the key was removed. The setup page for the key provider shows the access Anthropic needs.
3. On AWS KMS, the key policy lists workspaces but leaves out this one.
4. On AWS KMS, an IP condition blocks Anthropic's outbound IP addresses.

If the key turns out to be enabled, the second cause comes next, and it fits the recent permissions cleanup.